Retention until explicit deletion or configured expiration is what happens to a file stored for reuse with Claude, and it is the reason the Files API is not eligible for zero data retention (ZDR). Eligibility is a separate matter from maturity, as the feature is stable. Four platforms offer it with that status: Microsoft Foundry (hosted on Anthropic), Claude Models on Google Cloud (Anthropic managed), Claude Platform on AWS and the Claude API.